Workload Identity Federation and CLI sign-in are two ways to supply the Claude API credential that a support ticket routing project requires. They fit different situations. Workload Identity Federation is the option for a service, while CLI sign-in is the option for a developer working on their own machine. Both are examples of suitable credentials, and the project needs a credential alongside the installed Anthropic SDK.